Linking designs to tickets and tracking implementation requires a project tracker such as Linear, Asana or Jira. Usage data comes from product analytics tools like Amplitude or Mixpanel, while user feedback tools such as Intercom and Productboard provide raw feedback, feature requests and NPS data. A knowledge base such as Notion holds brand guidelines, design principles and a research repository. Figma, the design tool example, allows pulling designs, inspecting components and accessing design tokens. These are the five MCP integration categories in the README of the Design plugin in `anthropics/knowledge-work-plugins`, whose `CONNECTORS.md` file names every supported integration.